The Claude Code extension for VS Code, which adds a chat panel with Claude next to your files, has two prerequisites. The editor must be VS Code 1.94.0 or later. You also need an account: either a Claude plan that includes Claude Code, or a Claude Console account if you pay for API usage. Organizations that provide Claude through Amazon Bedrock, Google Cloud, Microsoft Foundry, or their own gateway follow a separate sign-in setup.